Dashboards is one of the six tags in the Zoom Accounts API, and it holds 26 operations according to the Accounts reference of the Zoom plugin for Claude. Every one of them is a `GET` request under the `/metrics` path. Together they cover chat, client feedback and client versions, CRC port usage, meetings, webinars, meeting quality and Zoom Rooms. Two examples:

```
GET /metrics/chat
GET /metrics/meetings
```